**Q: To send mail through the Zoom Mail API, I just POST to `/messages`, correct?**

Not quite. Sending has its own endpoint in the Zoom Mail API. The Mail reference in the partner-built Zoom plugin for Claude (Anthropic's knowledge-work-plugins repository) lists creating and sending as separate operations:

```
GET  /emails/mailboxes/{email}/messages       list_emails
POST /emails/mailboxes/{email}/messages       create_email
POST /emails/mailboxes/{email}/messages/send  send_email
```

POST on `/messages` is `create_email`, summarized as "Create a new email". The operation summarized as "Send out an email" is `send_email`, which is a POST on `/messages/send`. A GET on `/messages` runs `list_emails` and lists the emails from the mailbox.